A marketer at a payroll company is planning a dinner in Chicago. She needs a guest list of senior finance people at mid-sized manufacturers, and she has no list to start from.

Lead generation and prospect lists are one use of the Lusha plugin for Claude, which connects Claude to Lusha's business contacts database. It filters at two levels. People are found by title, seniority, department and location. Their companies are filtered by industry, headcount, revenue, technographics (the technology a company uses), funding and intent.

The marketer can combine both levels in one request to Claude, naming the finance department, senior roles and Chicago for the people, then manufacturing and a headcount range for the companies. Revealing any contact on the resulting list uses Lusha credits, and she sees the cost first.